Receivers, in agent identity for self-hosted Claude Managed Agents, are the MCP servers or gateways that check agent tokens against your published keys. After a signing key leak, they accept the leaked key until they get the new key set. Have each receiver's owner fetch or paste that set now. The owner should confirm that every instance dropped the leaked key, and then revoke each session or credential issued for your tokens.